Three different error codes show up in the logs of a dog-training chat that sends only the owner's newest message, and the developer asks whether one recovery fits them all. The app uses message threads, the beta on Claude's Messages API (`message-threads-2026-08-12`), with hand-written Python calling `claude-opus-5-6`. All three codes can lead to a replay, where the full conversation from the app's own copy is sent with `thread={"type": "create"}`, but the conditions differ.

| Code on a continue request | Last reply was normal | Last reply came from a replay |
|---|---|---|
| `thread_already_continued` | replay | replay |
| `thread_continue_in_flight` | replay | replay |
| `thread_not_found` | replay | stop threading |

The first two ignore recent history. `thread_not_found` straight after a replay points to a conversation the API can't store, so the code sends it without `thread` from then on.